The sandbox in Claude Managed Agents (beta) is where oversized tool output ends up. If a tool's output exceeds 100,000 characters, roughly 25,000 tokens, it is written to a file in the sandbox automatically. The model is then given a truncated preview along with the path of that file. The complete output stays reachable, because the model can read it from the file.